"When did the retry behavior change?" is a single question, yet an open-source project's maintainer bot must read thirty changelog files to answer it.

A one-question-at-a-time agent on Claude Managed Agents (beta) may delegate that reading to copies of itself in a multiagent session. The roster, its list of subagents, is `{"type": "self"}`, dynamic workflows are disabled, and the `system` prompt has no sentence about starting a workflow run. In Python:

```python
agent = client.beta.agents.create(
    name="Changelog bot",
    model="claude-opus-5-6",
    system="When a question needs many files read, delegate the reading to copies of yourself. Check your answer before replying.",
    multiagent={"type": "multiagent_20261001",
                "subagents": {"type": "enabled", "predefined_agents": [{"type": "self"}]},
                "workflows": {"type": "disabled"}},
)
```

Workflows stay on in two cases: a question that spans hundreds of documents, and a requested team of helpers or specialists, even one that works on a single item at a time.